`evals/routing_accuracy.jsonl` is an older eval included in the support-desk example of Anthropic's single-agent-loop-kit. It checks one thing only: which subagent was picked. The file sits beside `evals/golden.jsonl`, the end-to-end eval that grades what the agent did and what it told the customer. The system under test starts as a router in front of six subagents.